**What details come back for each workspace? I'm hoping for more than a name and an ID.**

You get more than that. In the example response for the Claude API's List Workspaces endpoint (`GET /v1/organizations/workspaces`, beta organization API), the Workspace object has `type` set to `"workspace"` and these other fields:

- `id`, a `wrkspc_...` ID, and `name`
- `created_at` and `archived_at` timestamps
- `compartment_id` and `display_color` (shown as `"#6C5BB9"`)
- `external_key_id`, an `ekey_...` ID
- `user_profile_id`, a `uprof_...` ID
- `tags`, holding key-value pairs such as `"env": "prod"` and `"team": "platform"`
- the nested objects `data_residency` and `inference_data_privacy`

Each such object sits inside the response's `data` array.